After merging a fix to his team's Plugin repository, Andre wants to confirm that Claude has seen the new commit.

He can check `last_sync_read_sha` through List Plugin Marketplaces (`GET /v1/organizations/plugin_marketplaces`) in the Claude API. A plugin marketplace is where Plugins live, and this field is the commit read by the last synchronization attempt that reached its repository. A match with his commit shows that it was read, but not that its content was accepted; for that he reads `sync_status`, the outcome of the most recent synchronization.

An older commit may also appear, because an attempt that ends `failed_auth` or `failed_transient` leaves the field unchanged. The value is null until an attempt has first read the repository, and null for any marketplace that is not synchronized from a repository. The Plugins API serves Claude Enterprise organizations only, excluding those with HIPAA readiness enabled.